Rosa runs a small ceramics studio and writes her own newsletters late at night. She already spends part of each day working in Claude and wishes the email work could happen there too, as long as nothing reaches customers without her say.

Migma is a plugin on the Claude marketplace, at claude.com/marketplace/plugins/migma, for running email marketing from Claude. It designs campaigns that match a business's brand and sends them once the user approves. The listing also claims that Migma gets better with every send. To start, Rosa opens that page and chooses "Add to Claude", which opens in a new tab. She can then work on her campaigns from Claude and give the go-ahead when one is ready.